The platform engineer at a brewery group runs the gateway that all internal apps call through. After the apps move to the C# v13, Go v2 and Java v3 SDKs, she sees tasting-note requests arrive with a token in `Authorization` and an API key in `X-Api-Key`. She asks whether the gateway can pass both along untouched.

It should not. The Claude API expects one credential for each request, and here that credential is the API key. The token exists for the gateway alone. The gateway has to remove its `Authorization` header before it forwards the request, leaving `X-Api-Key` in place.

This step belongs to the migration to API version `2026-10-21` for any of those three clients that sends a gateway token together with a key. Setting the headers correctly in the client covers only half of the work.